**`system.message` event (Managed Agents, Amazon Bedrock, beta)**

`system.message` is a mid-conversation system message in a Managed Agents session on Amazon Bedrock. Its content is appended to the session as a `role: "system"` turn. The `content` array accepts text only: every block has `type: "text"` and a `text` string of at least 1 character. While the event is queued, `processed_at` is omitted, as in this example:

```json
{
  "type": "system.message",
  "id": "sevt_01ABCDEFGHJKLMNPQRSTUVWX",
  "content": [{"type": "text", "text": "Answer in French from now on."}],
  "sent_by": null
}
```